**Avoiding Google verification for Claude Desktop on 3P's Google sign-in**

Enterprises that want users to sign in to Claude Desktop on 3P with Google accounts, reaching Google Cloud's Agent Platform (formerly Vertex AI), can skip Google's verification entirely if their project sits inside a Google Workspace organization. The app is then restricted to that Workspace's users, and no requested scope triggers verification. To get this, go to the project where you enabled Claude models, open **APIs & Services → OAuth consent screen** in the Google Cloud Console, and pick the strongly recommended user type for enterprise deployments, **Internal**.